**What options does `drawWebView` take in the Zoom Layers API, and what happens if I leave them out?**

`drawWebView()` positions your app's OSR (Off-Screen Rendering) webview within the Layers canvas. The partner-built Zoom plugin in Anthropic's knowledge-work-plugins repository documents it as:

```typescript
drawWebView(options: DrawWebViewOptions): Promise<GeneralMessageResponse>
```

There are five options, each with a default. `x` and `y` set the position in the OSR target area and default to `0`. `width` and `height` set the size in that area and default to the full rendering width and full rendering height. Those four are `PixelValue`s, meaning `"Npx"`, `"N%"` or a raw number. The fifth, `zIndex`, is a number controlling stacking order, with a default of `1`.